**The advisor tool's `model` field counts as a `tools` edit**

The `model` in the advisor tool definition (beta) names the model that advises the executor, and it must become `claude-fable-5-2` or `claude-mythos-5-2` when the executor moves to Claude Fable 5.2. Changing it edits `tools`, so make the change in new conversations. A request that sends earlier thinking blocks back afterward fails the prefix check, which catches mid-conversation edits. The result is a 400 error, unless `prefix_mismatch_behavior` is set to `"drop_block"`, which drops the affected blocks.